Every time the maintainer of a property-management dashboard tries a new technique with Claude, he writes it from a blank file, guesses at the structure, and loses an afternoon to debugging. He has started a private folder of half-working scripts, yet he trusts few of them. What he wants is example code that he can reproduce on his own machine.

The Claude Cookbook is built for this. It lives at https://platform.claude.com/cookbook and provides replicable code samples and implementations. Replicable means that a developer can repeat the sample and then adapt it.

His new routine is to check the Cookbook before writing anything, reproduce a relevant sample, and carry the pattern into the dashboard's tenant-messaging code. A developer who needs an entire deployable application would look instead at the Claude Quickstarts, at https://github.com/anthropics/claude-quickstarts.